A Claude API key scoped to the whole organization needs one more header than the basic three (`Content-Type`, `x-api-key` and `anthropic-version`). Requests made with such a key must also give a workspace ID, a string that begins with `wrkspc_`, and they send it in `anthropic-workspace-id`. The rule covers calls such as the Messages request below but does not extend to the Admin API, which refuses the header.

```bash
# Replace wrkspc_... with the actual workspace ID
curl -s https://api.anthropic.com/v1/messages \
  -H "anthropic-workspace-id: wrkspc_..." \
  -H "Content-Type: application/json" \
  -H "x-api-key: $ANTHROPIC_API_KEY" \
  -H "anthropic-version: 2026-10-21" \
  -d '{"model":"claude-opus-5-6","max_tokens":16000,"messages":[{"role":"user","content":"Hello"}]}'
```